Summer is over, and a camp's scheduling app has had Claude produce activity rosters all season. The developer kept no record of what was generated and wants to look everything over, then discard an obsolete roster.

The rosters were created by Agent Skills (instruction and script folders run through the code execution tool), and such files are handled through the Files API on Claude Platform. Two Python SDK calls cover the review and the cleanup. Iterating `client.files.list()` goes through all files, and each one has a `filename` and a `created_at` value. Calling `client.files.delete` with a file's ID removes that file.

```python
client = anthropic.Anthropic()

for file in client.files.list():
    print(file.created_at, file.filename)

file_id = "file_011CNha8iCJcU1wXNR6q4V8w"
client.files.delete(file_id=file_id)
```

Deletion takes the ID rather than the name. For a Skill-generated document, the ID is the `file_id` that the Messages API response returned in its code-execution tool result blocks.